Benevity, Blackbaud and Candid are nonprofit connectors in Claude for nonprofits, and Claude reaches these platforms through the Model Context Protocol (MCP). Benevity opens a database of validated nonprofits for cause discovery and research. Blackbaud connects to Raiser's Edge NXT for donor records, gift history, events and personalized communications. Candid searches nonprofits and foundations, with detailed profiles, financials and grant data.